An IT administrator at a mortgage lender gets a ticket from the loan officers: they want their nCino Mortgage pipeline reachable from Claude. Her developers are booked for months, so she needs to know whether someone must write a connector, and she also wants to know how the connection is secured. The Claude marketplace listing for nCino Mortgage LO MCP answers both points. According to the listing, the plugin is built on the open Model Context Protocol (the MCP in its name) and "connects with no custom integration code," so by that claim there is no connector for her developers to write. On security, the listing says the plugin is secured with OAuth 2.0 and PKCE. The listing page offers an "Add to Claude" link.